# Reporting Claude Code spend at contracted rates

Claude Code reports cost at list price by default. An organization that pays different rates can set `modelPricing`, a managed setting available from v2.1.242, so that developers see figures matching the bill. The numbers must be entered by hand: Claude Code does not fetch them from a contract or from the Claude Console.

The setting has two optional parts. `overrides` is a map of per-model rates in USD per million tokens. `multiplier` scales every computed cost, giving a flat discount or markup. Either can stand alone, and they can be combined:

```json
{
  "modelPricing": {
    "multiplier": 0.85,
    "overrides": {
      "claude-sonnet-4-6": {
        "input": 2.4,
        "output": 12,
        "cacheRead": 0.24,
        "cacheWrite": 3
      }
    }
  }
}
```

Here Sonnet 4.6 receives its contracted rates first, and then all figures drop by 15%, the Sonnet row included. Its input rate of 2.4 is therefore reported as 2.04 and its output rate of 12 as 10.2.

A `multiplier` greater than 1 and at most 10 works as a markup, but only from v2.1.271. Earlier versions warn, disregard the value and still apply the remainder of `modelPricing`.

The resulting rates appear in five places: `/usage`, the status line, the Agent SDK's `total_cost_usd`, the `--max-budget-usd` limit, and the OpenTelemetry cost metric and events.

One other route exists when no managed source sets the key. A host application that embeds Claude Code and sets `CLAUDE_CODE_PROVIDER_MANAGED_BY_HOST` can pass its own table through the SDK's `managedSettings` option, which takes effect in v2.1.246 or later.